Five database engineers chat in a public Slack channel, and their lead, Ana, wants Claude to hold an elevated credential there. She reasons that only her five people use the channel, so only they would benefit.

Claude Tag doesn't limit access to a channel's current members. A bundle, the unit of access an admin attaches to a channel, grants its access to anyone who joins a public channel it is attached to. In most Slack workspaces anyone can join a public channel, so the channel's join policy becomes the effective access control for whatever the bundle grants.

Elevated credentials belong in private channels. Ana should use a private channel for this work and add Claude to it in Slack, which makes its page appear on the **Channels** tab at `claude.ai/admin-settings/claude-tag`. An Owner or Claude Tag admin then attaches the bundle with **Add > Bundle** under **Claude's access**.